**Threat model: who can satisfy a GitHub Actions federation rule?**

A workload identity federation rule in the Admin API decides which GitHub Actions tokens may be exchanged to act as a service account. Its `match` argument holds that decision. This is the recommended form in the Python SDK, passed to `client.beta.organization.federation.rules.create` (an `org:admin` OAuth token is required):

```python
match={"audience": "https://api.anthropic.com",
       "claims": {"repository_id": "<repo-id>", "repository_owner_id": "<owner-id>",
                  "ref": "refs/heads/main", "event_name": "push"}}
```

**A workflow in another repository.** The `repository_id` and `repository_owner_id` claims tie the rule to one repository and its owner. Both values are printed by `gh api repos/OWNER/REPO --jq '.id, .owner.id'`. Write them inside quotes, since claim values in a match are strings.

**A job on another branch.** The `ref` claim limits the rule to `"refs/heads/main"`.

**An outsider acting on main.** Some events other than a push can be started on main by people outside the project. The claim `"event_name": "push"` shuts those out, so it stays in the rule even when `ref` appears to be enough.

**Someone who can push to main.** Here the rule offers no further filter: whatever job a push to main starts will match. The control lives on the GitHub side, and it is protection of the main branch.

**A token requested for a different audience.** The rule expects `https://api.anthropic.com`, and the deploy workflow has to request that audience.

One design choice concerns reliability of the match itself. The rule compares individual claims and leaves `subject_prefix` unused, because GitHub writes the token's subject (`sub`) in more than one format.